**Our tracing setup attaches about a dozen attributes to every job. Can I copy all of them into a Managed Agents session's `metadata`?**

Not all twelve as separate keys. The `metadata` field on a Claude Managed Agents session is an object for user-provided key-value pairs, and it holds a maximum of 8 keys.

Pick the attributes that matter most for recognizing the session, for example a job ID and a team name. The remainder can stay in your own system, stored against the session's `id`. A human-readable label does not need to use up a key, because sessions have a separate `title` field. Both `metadata` and `title` can be overridden later through a session update, so your first choice is not final.